**Filtering a swap reprice by account number or activity**

Selecting the clearing account by its ERP account number calls for the flag `--account-value`, used instead of `--account-name`. Restricting the run to certain activities, when the user asked for that, takes a flag such as:

```bash
--activity-tags SWAP "STAKING LOCKUP"
```

These flags sit alongside `--input`, `--output` and `--mutations-output` on a script that deals with MCP response shapes, filters by account, builds the preview and produces the mutation JSON. That script is `orchestrate_reprice.py`, kept in the `scripts/` directory of the tres-asc845-swap-reprice-skill in the TRES Finance plugin for Claude Code.